`/claude-api build-eval` is the claude-api skill's workflow for building an eval of a Claude-powered application, meaning a way to measure whether the app works. It always requires two sign-offs from the user, one on the inputs and one on the grading method. Once the sign-offs are cleared, the eval is ready to hand over. It then has four parts: an input set the user has reviewed, a grading method the user has validated, a script that runs, and a baseline number.